Until a second variant of a Claude app has been evaluated, the only results on disk are the baseline's. The claude-api skill's eval report is still useful at that stage: it lists the cases in a table and leads to each conversation, through click-through transcripts in the full viewer or trace-file links in the lite report. With just the baseline present, `report.html` acts as a pure eval viewer.